The `identity_token_provider` function is invoked repeatedly over a client's life: the Anthropic Python SDK calls it every time a new access token is needed for Workload Identity Federation. It is passed to `WorkloadIdentityCredentials`. For Idira Secure Workload Access (SWA), it fetches a JWT-SVID (the short-lived identity token) from the SWA Agent and returns the token as a string through `svid.token`. Here `jwt_source` is a `JwtSource` from the `spiffe` package:

```python
def fetch_jwt_svid() -> str:
    svid = jwt_source.fetch_svid(audience={"https://api.anthropic.com"})
    return svid.token
```